Educators who want to move teaching content from Claude straight into their MagicSchool Resource Library need their organization to enable a connector first. Availability is the organization's decision, and saving works only once it has been turned on. The connector in question is the MagicSchool Connector, which appears on the Claude marketplace as MagicSchool AI.